Vault-related requests from code in a `limited` cloud sandbox of Claude Managed Agents (beta) can meet four Claude API messages, each recognized by its opening words:

- 400, `Requests sent from a sandbox with restricted network access are not allowed to validate a credential.`: validating an `mcp_oauth` credential.
- 403, `The organization that sent this request is not allowed from this sandbox.`: another organization owns the key.
- 403, `Requests sent from a sandbox with restricted network access are not allowed to set`: a credential request's `auth` content.
- 403, `Requests sent from a sandbox with restricted network access are not allowed to use this endpoint.`: creating or updating a vault or credential.